To have Claude start skipping files and email that carry blocked Microsoft Purview labels, an Owner on the Claude Enterprise plan opens Organization settings, goes to Data and privacy, and then to Blocked sensitivity labels. Until an Owner takes that step, the filter is inactive, because its default state is off. The best-effort feature switched on at that location is sensitivity label blocking.